New team members can start with a ready watch-list of channels on their first day, and colleagues in the same channels can get an identically sorted morning roundup of unread Slack, Teams and Gmail messages. In Claude Cowork this happens when one person shares the /message-sweep skill that they built, since that skill holds the author's list of channels and rules for skipping messages.